**My GitHub account has access to our internal plugin repo, so `validate_repository` can use that to check it, correct?**

It can't. In the Claude Enterprise Plugins API, `validate_repository` reads anonymously and handles only public repositories on github.com, so your own GitHub access plays no part. A private repository is reported as not found, and the validation report can also say that a GitHub sign-in is needed, using the code `marketplace_repo_sign_in_required`.

For a private repository, zip the marketplace directory and upload it to `POST /v1/organizations/plugin_marketplaces/validate_archive`. Take the same route for a repository on a host other than GitHub. The archive endpoint returns the same report. In the Python SDK:

```python
client = anthropic.Anthropic()

with open("marketplace.zip", "rb") as archive:
    report = client.organization.plugin_marketplaces.validate_archive(archive=archive)
```